**Q: My Claude agent chains tool calls where each step waits on the last, and I'm bouncing back to the API constantly. How does programmatic tool calling change that?**

Programmatic Tool Calling (PTC) moves the orchestration into code. Claude writes a program that runs the whole workflow in the code execution environment, making tool calls in a loop and maintaining state across them. What would have been many sequential API round trips becomes fewer calls with smarter orchestration. The call count won't always drop, though. Traditional tool calling can sometimes batch operations into a single turn, at the cost of sending all the raw data through the model's context. In the Claude Cookbook's expense comparison (November 24, 2025, `claude-sonnet-4-6`), the table showed 4 API calls for each approach.